**When the members of one group lose access to Claude Enterprise**

Members of a single identity provider (IdP) group can be locked out of a Claude Enterprise organization when the group's name has changed. In organizations that use SCIM to provision accounts from the IdP, Claude.ai stores a configured name for each mapped group. Once the IdP's name differs from that configured name, the group's members cannot reach the organization, and they stay out until an admin brings the mappings up to date. The setting to correct is the SCIM group mapping, and a renamed group has to be re-synced with Sync under SCIM directory sync.